A performance engineer writes a personal Claude Code plugin that should inject a profiling library into every process the session starts. At work, the plugin's attempt to change the environment is refused.

Claude Code's sec-default mod, the security default for organizations, refuses a person's plugin that sets or unsets any of ten variables through `$.env.set`. Each can load code into a child process the engine starts, and a managed hook's command is one such child. The ten fall into three groups:

- The loader's: `LD_PRELOAD`, `LD_LIBRARY_PATH`, `LD_AUDIT`, `DYLD_INSERT_LIBRARIES`, `DYLD_LIBRARY_PATH`, `DYLD_FRAMEWORK_PATH`
- A shell's start file: `BASH_ENV`, `ENV`, `ZDOTDIR`
- The runtime's options: `NODE_OPTIONS`

The sec-default README calls this pin a list, not a boundary: it protects the organization's hook commands and tools from accidents and careless plugins, not from hostile ones.